Anthropic skills are skills that Anthropic itself creates and maintains for Claude. A skill is a folder of instructions, scripts, and resources that Claude loads for a specialized task. Anthropic skills include enhanced document creation for Excel, Word, PowerPoint, and PDF files. They are available to all users, and Claude invokes them automatically when they are relevant. Like the skills feature generally, they require code execution to be enabled.